**Questions and answers about Code Simplifier**

*What is it, and how widely has it been installed?*
Code Simplifier is an agent, distributed as a plugin, that simplifies and refines code while preserving functionality. The install count shown on its listing in the Claude plugin marketplace was 346,763.

*What does it do to deeply nested or repetitive code?*
The marketplace listing says that the agent cuts down nesting depth, which is how many levels of code blocks are placed inside each other, and that it removes redundant code.

*Does it change names?*
Yes. Improving variable naming and function naming is among the edits that the listing attributes to it.

*How does it treat nested ternaries?*
A nested ternary is a short conditional expression with another one embedded in it. Code Simplifier swaps these for conditional structures that are clearer, and switch statements are the example that the listing gives.

*Which coding standards guide its edits?*
Established ones, according to the listing, with React best practices, ES modules (the standard JavaScript module format) and function declarations with explicit returns named among them.

*Can a user choose what it reviews?*
A direct request works. The user asks the agent to review particular files or sections of code. For a single component, the listing suggests a prompt like "simplify this component." For functions that were just edited, it suggests one like "refine the recently changed functions for clarity."